**Q: The all-zeros address isn't a real counterparty, so I'd expect the TRES contacts export to filter it out. Does it?**

It doesn't. The `tres-export-3rd-party-contacts` skill, which belongs to the TRES Finance plugin for Claude Code and exports unidentified external addresses to an XLSX workbook, includes the zero address in the output if it appears:

```
0x0000000000000000000000000000000000000000
```

The skill's reasoning is that the user may still want to label it as "Burn Address" or something similar. Keeping the row leaves that choice to the person filling in the Contact Name column before the sheet is imported into TRES.